**Q: Edited `config.py` in the Agent SDK workshop, saved, agent behaves exactly the same. Doesn't it pick up changes live?**

It doesn't. The agent in Anthropic's anthropics/agent-sdk-workshop repository loads `config.py` once at startup, and there is no hot reload. An agent that is already running keeps the configuration that it started with, no matter what you save afterwards.

Restart it after every config change. Press Ctrl-C to exit, then run the demo again:

```bash
./workshop demo
```

The new run reads the edited `config.py`. If you make several rounds of changes, restart between each round so that you are testing the settings you just wrote.